**`CLAUDE_CODE_CERT_STORE`**

`CLAUDE_CODE_CERT_STORE` controls whether Claude Code reads the operating system's trust store, the machine's collection of trusted certificates. Reading that store is the default on the native Claude Code binary and on Node 22.15 or later. The behavior matters when Claude Code signs in to a Claude apps gateway whose TLS chain is signed by a private certificate authority: if that authority is installed in the OS trust store, developers should be on a current runtime.